Four disciplines decide whether eval hill-climbing (`/claude-api hillclimb`) works, since the loop of rerunning a fixed eval on a changing Claude-powered app is itself simple.

1. Read the actual transcripts instead of pattern-matching on summary stats.
2. Know which change produced which effect.
3. Keep a clean record of what was tried.
4. Do not tune on the same cases that are scored.